**Two quick ones on Claude Desktop config: is there a separate credential helper script setting for Windows, and an allowlist for the MCP servers from plugins?**

Yes to both, added in Claude Desktop v2.2553.0 (2026-09-17). The MDM key `inferenceCredentialHelperWindows` is a string naming the helper script for Windows, and its JSON path is `inference.credential.commandWindows`. The MDM key `allowedPluginMcpServers` is an array of objects listing the allowed plugin MCP servers, and its JSON path is `mcp.allowedPluginServers`. Each entry is an object with a `serverUrl`, not a bare string:

```json
{
  "inference": {
    "credential": {
      "commandWindows": "<string>"
    }
  },
  "mcp": {
    "allowedPluginServers": [
      {
        "serverUrl": "<string>"
      }
    ]
  }
}
```